Nine categories of organizational context are worth searching for when a plugin is tailored to a company, going by one reference file in Anthropic's knowledge-work-plugins repository. Three concern organization values: workspace/project IDs, team conventions, and channel/team names. The other six concern tool names, namely the organization's source control, project management, chat, analytics, design and CRM tools. This breakdown comes from `search-strategies.md`, which belongs to the cowork-plugin-customizer skill in the cowork-plugin-management plugin.